# Lab: telling a one-time drop from a recurring one

This exercise uses two conversations on `claude-mythos-5-2`, a model with preserved thinking, through the Claude API. Neither application set `thinking` originally. Both now send the beta header `anthropic-beta: thinking-binding-controls-2026-08-01` with:

```json
{"thinking": {"type": "adaptive", "block_binding": {"prefix_mismatch_behavior": "drop_block"}}}
```

Since models with preserved thinking default to adaptive thinking, the new parameter changes only how invalid blocks are treated. The API drops them and names each one in the `input_transformations` array.

**Conversation A** had its `system` edited once, after thinking blocks 1 and 2 existed.

| Request | Outcome |
|---|---|
| 1, no `"drop_block"` | 400 error |
| 2 | 1 and 2 dropped; 3 is new |
| 3 | 1 and 2 dropped; 3 kept; 4 is new |
| 4 | 1 and 2 dropped; 3 and 4 kept; 5 is new |

The same two blocks are dropped each time, and newer reasoning accumulates.

**Conversation B** has code that rewrites `system` on each turn. Here every turn loses the thinking from the turns before it.

**Analysis.** Dropping has a price in both cases. The prompt cache is invalidated from the first dropped block on, Claude can produce more output tokens redoing reasoning it can't read anymore, and quality and latency can be affected. In B, the increase recurs turn after turn.

**Verdict.** A is an intended use: an existing conversation stays alive while the change is fixed. A planned drop after the developer's own summary is the other. B uses the setting to conceal an ongoing change, and its code needs fixing. In either case, run evals on the real workload before depending on `"drop_block"`.